**Checking an agent team's wiring before adding tools**

Before you plug in your own tools, prompts and question, one quick run can confirm that a lead-and-helpers team is connected properly. The Python Claude Cookbook notebook "Multi-agent teams under latency pressure and budgets", published September 18, 2026, ships with no task, and with `TASK_TOOLS` empty the agents answer from what the model already knows. So that helper activity appears in the log, the lead is told outright to spawn one helper each for quicksort, mergesort, heapsort and timsort. The notebook calls this run its end-to-end test, and the sorting question serves as a check, not as a model for real tasks.